An administrator whose tenant is in GCC High downloaded the install file for the Claude pane in Office from the plain address and deployed it. A week later he notices that he never specified his cloud.

The file is the manifest of Claude for Microsoft 365, an Office add-in in early access in Claude for Government. The cloud is chosen with a parameter at the end of the download address. GCC High tenants add `?officecdn=gcch`, DoD tenants add `?officecdn=dod`, and GCC tenants can add `?officecdn=gcc`:

```text
https://<claude-for-government-host>/office/manifest-fedstart.xml?officecdn=gcch
```

The choice should be made before the first deployment. Changing it afterward takes three steps: he removes the add-in in the Microsoft 365 admin center, downloads the file again with the new parameter, and deploys the new file.